**Maintainer and Core Maintainer: sponsors and approvers in MCP**

Maintainer, the steward of a named area in the Model Context Protocol (MCP) project, is a role that needs 1 sponsor, either a Maintainer or a Core Maintainer. The Core Maintainers approve the nomination. Core Maintainer, the project-wide technical leadership role, follows a different path: a majority of Core Maintainers nominates the candidate and the Lead Maintainers approve. Lead Maintainers may instead appoint a Core Maintainer directly.